**Choosing between `.pkg` and `.dmg` on a Mac**

An administrator deploying Claude Desktop through MDM to Macs whose users have standard accounts needs the `.pkg` installer, named Claude PKG. Someone installing by hand, who drags **Claude.app** into the Applications folder, uses the `.dmg` from claude.com/download instead. These are the two macOS choices when rolling out Claude Desktop on third-party (3P), the setup in which a managed configuration switches the app to third-party inference.